`diagnostics.previous_message_id` is the request field that links one turn of a Claude API conversation to the turn before it for cache diagnostics, the feature that reports where two consecutive prompts diverged. In a multi-turn loop it is sent on every turn. The first iteration sets it to `null` (`None` in Python), which opts in without an earlier message to compare against. Each later iteration sets it to the `id` of the previous response, so the value moves forward as the conversation grows.